When a team no longer needs Claude to use a GitHub repository from Slack, dropping it from one Claude Tag Bundle may not end the access, since another Bundle could still grant it. Look for such remaining access before you act. Then resend the list that held the repository with that name left out, or send an empty list to clear the whole list. Both are done with a Bundle repositories update in the Claude Tag API, a beta restricted to Claude Enterprise organizations.